Measuring how many tokens a request contains is an open question for anyone calling Claude Fable 5.2 or Claude Mythos 5.2 through Amazon Bedrock. No verification has shown that it works for these models there, and none has shown that it fails. Claude Platform's availability label for that state is "unconfirmed", which differs from "not supported", and it applies to token counting for both models on Bedrock.